Someone asks a smart-home assistant to dim the kitchen lights, and the Claude API request carries 50 tool schemas into context, for thermostats, blinds, sprinklers and everything else in the house. Only one of them matters for this command.

Tool search on Claude Platform keeps tool definitions out of the context window until Claude asks for them. Setup has two parts. The developer marks the tools with this setting:

```
defer_loading: true
```

The developer also adds a tool search tool, through which Claude discovers the deferred tools on demand.

The trade is a small amount of latency, one extra turn to look up a tool, for a large reduction in baseline context usage. For the lights request, Claude spends a turn finding the lighting tool, while the schemas it hasn't asked for stay out of context.